**The Investigation Sequence in root-cause-capa, Steps 1 to 4**

Anthropic's Claude for Manufacturing plugin includes a skill named root-cause-capa, which directs Claude through a nonconformance investigation in a fixed order.

**Step 1: one timeline.** Data from sensors, inspection, production and maintenance is aligned onto a single zone-aware timeline around the event. No other step carries as much risk, in the skill's own assessment, and it accounts for most of the work. The difficulty is that one system may log UTC, another plant local time, and a third no time zone.

**Step 2: computed figures.** Pattern checks run in code, and their numbers are printed in a figures block that the prose then quotes. Comparisons belong there too. The control limits, the measured value and the multiple by which it exceeds the limit must come out of the same code. The skill warns that dividing from memory by a limit computed in code puts a wrong sentence under a correct chart.

**Step 3: causal chains.** A candidate cause is written as linked steps, such as material lot variation → hardness above nominal → tool wear accelerated → dimension drift. A bare label does not qualify. Supporting and contradicting evidence attaches to every link as a For line and an Against line, each citing its source record. Any link with an empty For line is called the weak point of that chain, in those words.

**Step 4: ranking and the next test.** Once the candidates are ranked, a required line follows that begins "Cheapest discriminating test:". It picks one test from across all the candidates, the one that settles the most for the least effort, and identifies the candidates it separates. The skill says this line turns a ranked list into tomorrow morning's plan.